A meeting-notes product built on the Claude API has thousands of accounts. Anthropic has told its maker that customers apply directly for zero data retention (ZDR), and a developer proposes emailing the application link to every account at once.

A mass mailing doesn't fit how Claude Platform's application works. Vendors should refer, and send enrollment links to, only end customers (the vendor's own customers) who need ZDR and are likely to qualify. The application is for an end customer that meets all three conditions:

- It's an established company that Anthropic can verify from public records.
- It has a direct agreement with the vendor.
- It uses the vendor's product for its own internal business use.

The developer should filter the accounts that need ZDR against these conditions, then create links only for the ones that remain.